**Sending non-ASCII text with `curl` in Git Bash**

Characters outside the ASCII set can come out garbled when `curl` runs in Git Bash. In Claude Code, the way around this is to have Claude print the text with `echo` and pipe that output into `curl`. Make that request when Claude Code shows the warning `curl in Git Bash can garble the non-ASCII characters`.